To verify signatures quickly, a developer at a document signing service wrote code that takes whatever issuer address appears in an incoming JWT and downloads keys from it straight away.

For workload authorization grants from Claude Managed Agents, that order is wrong. These short-lived JWTs identify an agent and its organization, and are in beta with access by request. Keys should be fetched only after `iss` matches a customer issuer the server has stored, meaning the Anthropic URL that identifies a customer. The sequence is:

1. Match `iss` exactly against a stored customer issuer URL.
2. Read `/.well-known/openid-configuration` under that URL.
3. Check that its `issuer` equals the URL.
4. Fetch the keys at its `jwks_uri`.

The server then verifies the signature with the key identified by the `kid` in the grant's header.